**Claude Platform on AWS: region versus inference geography**

Claude Platform on AWS is an inference provider for Claude Desktop on third-party (3P), the deployment mode that sends model requests to a provider you configure. Your workspace's AWS region sets the address that Claude Desktop calls. It does not set where inference runs. The workspace's default inference geography is the setting for that. To keep inference in the United States on Claude 4.6 and later models, set the default inference geography to `us` and allow only `us`.